`/html-plan` is the slash command that invokes the html-plan community plugin. A description of the task to be planned follows the command on the same line. The plugin's README gives this example:

```
/html-plan add send later to the composer
```

Here the words `add send later to the composer` are the task description. In response, html-plan produces the plan as one HTML page.